# Decision Guide: Reference Audio or a Scripted Voice in QuickDesign

The QuickDesign skill in the anthropics/claude-plugins-community repository gives Claude a rule for choosing how to handle voice in multi-segment videos made with Seedance 2.0 R2V (reference-to-video).

**Does the user want every segment to sound like the same person?** Requests worded as "voice continuity", "same voice" or "use this audio as reference" point to `--reference-audio`, not text-to-speech (TTS). That QuickDesign CLI flag feeds Seedance R2V's native `audio_urls` parameter, and the skill names it as the correct tool for a consistent voice in a multi-segment UGC (user-generated-content style) video. Chaining TTS, voice cloning and lipsync is the wrong tool for this case.

**Does the user explicitly want a scripted voice?** Dubbing a custom voice over Seedance video is the skill's example. TTS plus voice clone plus lipsync is reserved for requests like that one.

**Do the segments need different lines?** That alone is no reason to switch to TTS. According to the skill, `audio_urls` fixes timbre, pacing and accent feel, while each segment's prompt determines the words through quoted speech.

**What does the wrong choice cost?** By the skill's estimates, the cloned-voice chain costs about twice as much, wasting around 330 credits per video, and takes about 12-15 minutes where reference audio takes about 6-8.

The skill supplies a plan template for the usual case:

> "Voice-locked multi-segment: Seg 1 native audio → extract → pass to Segs 2..N as `--reference-audio` (Seedance R2V native voice matching). Cost ≈ N× R2V (no extra orchestration)."